**I want to see how much traffic a competitor's site gets and how it ranks. Which tools in the Similarweb plugin for Claude deal with that?**

Six tools in the Similarweb plugin's Claude marketplace listing have names that concern website traffic and ranking:

- `get-websites-traffic-and-engagement`
- `get-websites-traffic-sources`
- `get-websites-website-rank`
- `get-websites-referrals-agg`
- `get-websites-similar-sites-agg`
- `get-websites-top-sites-by-category-agg`

Judging by the names, the first is the closest match for traffic volume and the third for rank. The others refer to traffic sources, referrals, similar sites, and top sites by category. All six share the `get-websites-` prefix, and the last three end in `-agg`.